For work on people's records in OneSignal's customer engagement platform, an AI agent has tools grouped around four subjects. Users are covered by `create_user` and subscriptions by `create_subscription`. Aliases have two tools, `create_alias_by_subscription` and `create_or_update_alias`. Identities also have two, `get_user_identity` and `get_user_identity_by_subscription`. These six tools belong to the OneSignal MCP server, the Model Context Protocol (MCP) connector that the Claude marketplace lists under the name OneSignal.